`header` is an optional string attribute of an entry in `usageTags`, the beta key (since 18.57950.0) that defines user-applied tags in Claude Desktop on 3P (third-party deployments). When it is set, each model request that has the tag also carries the tag's value in the named header. A request without the tag keeps whatever value `inferenceCustomHeaders` (Custom inference headers) gives that header. Code sessions that a launcher starts never send the tag in it.